**When a plugin's guard can't answer**

Aiko wrote a Claude Code plugin that inspects actions and stops the ones that would touch her game studio's generated asset files. She wonders what happens when her code never receives an action or when its verdict never gets back: does the action slip through?

Claude Code 2.1.299 (October 14, 2026) made plugin hooks fail closed, meaning that a breakdown leads to refusal. An action that a plugin hook can block is refused, not let through, in two cases: when the hook cannot be handed the action, and when the hook cannot hand back its answer. If the tool already ran, its result is withheld.

On 2.1.299 or later, a refused action or a withheld tool result doesn't necessarily mean that Aiko's hook chose to block. It can also mean that the exchange with the hook failed.